An app that creates, updates or deletes knowledge base articles for Zoom Virtual Agent, or that creates a sync request, is calling the APIs that Zoom's classic OAuth scope list groups under a single scope. Those APIs are Create article, Update article, Delete article and Create sync request. In the classic scopes reference bundled with the partner-built Zoom plugin in Anthropic's knowledge-work-plugins repository, that scope is `zva:write:km_kbs`, and its description reads "View and manage your knowledge bases and articles".